Thousands of safety data sheets wait in a paint distributor's queue, and a Python loop sends them to Claude one by one. A handful of master catalogs also get queried again and again.

Two features scale PDF work on the Claude API. The Message Batches API processes many PDFs in one request, and prompt caching improves performance for documents analyzed repeatedly. Each batch entry has a `custom_id` and `params`; `pdf_data` is a base64-encoded sheet:

```python
import anthropic

client = anthropic.Anthropic()
message_batch = client.messages.batches.create(requests=[{
    "custom_id": "sheet-1",
    "params": {
        "model": "claude-opus-5-6",
        "max_tokens": 1024,
        "messages": [{"role": "user", "content": [
            {"type": "document", "source": {
                "type": "base64",
                "media_type": "application/pdf",
                "data": pdf_data,
            }},
            {"type": "text", "text": "List the storage instructions."},
        ]}],
    },
}])
```

For the catalogs, add `"cache_control": {"type": "ephemeral"}` to the `document` block.